**Q: Right now I paste my instructions and my retrieved articles into one big system string for Claude. Is there a better layout for prompt caching when the articles get swapped out?**

Split `system` into two text blocks and give each its own `cache_control`. The instructions, which rarely change, go first. The RAG knowledge base (the retrieved documents) goes second. In a Python Messages API request:

```python
system = [
    {
        "type": "text",
        "text": "You are a research assistant. Provide citations for your sources.",
        "cache_control": {"type": "ephemeral"},
    },
    {
        "type": "text",
        "text": "# Knowledge Base Context\n[Current articles...]",
        "cache_control": {"type": "ephemeral"},
    },
]
```

The documents are now cached independently, so replacing them leaves the instructions cache and the tools cache valid. One warning applies to models with preserved thinking: editing earlier content during a conversation can return a 400 error when the request sends thinking blocks back, so send changes in a new message there.